**Add server, Remove and "Build a custom style" in the Claude Code VS Code extension**

The Add server form and the Remove action are part of the MCP servers dialog in the Claude Code VS Code extension. They let MCP (Model Context Protocol) servers be added and removed without leaving the IDE. "Build a custom style" is a walkthrough in the Output styles menu that writes a custom output style file and lists it right away. All three were added in 2.1.261, released on September 4, 2026.